Auto-generated summaries of meetings, transcripts, transcription in real time, smart highlights from recordings, and archives of conversations: these five capabilities are among what one Zoom product offers, according to the Zoom plugin for Claude. That partner-built plugin, hosted in Anthropic's `knowledge-work-plugins` repository, names them in its AI Companion Integration guide as features of Zoom AI Companion.